Follow-up emails, project updates and strategy documents can be drafted from meeting context inside a Claude conversation, "without leaving the chat," in the words of a plugin listing on claude.com. That claim comes from the Claude marketplace page for Spinach AI. The meeting context in question comes from the user's Spinach AI meeting history, which the plugin connects to Claude.